File links in a dental-supply distributor's internal wiki pass through a shortener that tidies long strings. Clicking one now yields an "invalid format" complaint, although the developer has confirmed twice that the URL pattern is the correct one for that kind of file.

In Claude's Compliance API, a 400 `invalid_request_error` reading `Invalid claude_file_id format` or `Invalid claude_gen_file_id format` means the ID in the path is not in a form the endpoint accepts. The first comes from `/v1/compliance/apps/chats/files/*`, the second from `/v1/compliance/apps/chats/generated-files/*`.

A wrong endpoint is one explanation, such as a `claude_gen_file_...` ID sent to the file endpoints. With that ruled out, the ID was cut short or changed. The message echoes the value sent, which can be compared with the original. Copy the ID afresh from the response that returned it, then resend.